**I'm new to this. When the Claude add-in for Word or Excel sends an error log to our collector, does the message quote what the user typed or what went wrong?**

It quotes neither. Claude for M365 sends a diagnostic log record to your custom OpenTelemetry collector when the add-in logs a warning or an error, and the body of that record is a fixed message written into the add-in's code. It is not drawn from the conversation, the open document, or an error message. When a tool call fails in the main conversation, for instance, the body reads `tool_execution_failed`. Detail comes from attributes such as `error_type` and `tool_name`. One attribute can hold outside text: the `reason` for an unreadable settings document can quote a value from it.